Claude Sonnet 5 has a reliable knowledge cutoff of January 2026, and its training data cutoff is also January 2026. Anthropic lists these as two separate values, which coincide for this model. The reliable knowledge cutoff is defined as the date through which a model's knowledge is most extensive and reliable. Claude Sonnet 5 itself was released later, on June 30, 2026.